A team might skip authentication on an internal Model Context Protocol (MCP) server, reasoning that its Claude Enterprise MCP tunnel is usable only by the organization that created it. The single-organization limit is real, yet callers coming through the tunnel are not authenticated by it. A private authorization server is no obstacle either, since sign-in can be configured through the same tunnel. The recommended practice is to require OAuth on every server that the tunnel reaches.